**`BetaFallbackState.Create()` in C#**

`BetaFallbackState.Create()` makes the state object for `BetaRefusalFallbackHandler`, the C# form of Claude's client-side refusal fallback middleware (beta). The state holds the position of the fallback entry that took over, and requests sharing it start at that entry.

```csharp
var state = BetaFallbackState.Create();
using (state.Use())
{
    // requests for this conversation
}
```

Create one state for each conversation, or one for any wider scope whose requests should move together. The other SDKs with the middleware treat their state in the same way.